# Handoff note: first two EFS setup tasks for our platform admin

Our company is approved, and we plan to offer Enterprise Frontier Safeguards (EFS) to customers on Claude Platform on AWS. This note covers what you do first. The same sequence applies on Claude Models on Google Cloud (Anthropic managed), with one change marked below.

**What you can leave out.** An approved company doesn't need to request access to EFS on either of these platforms, so don't file a request. Nothing else is waived: the terms still need accepting, and the account team's confirmation is still required.

**Task 1: accept the terms.** This needs an admin.

- In the Claude Console, go to the Grants or Programs page at https://platform.claude.com/settings/grants.
- Click **Open Verification Portal**.
- Follow the instructions titled "Accept the terms on Claude Platform on AWS".

Each platform has its own set of instructions for the terms. A company on Google Cloud opens the portal the same way and then follows "Accept the terms on Claude Models on Google Cloud (Anthropic managed)". Use the set that matches the platform you are on.

**Task 2: write to the Anthropic account team.** The steps that come after the terms are supplied by that team, so ask for them. A short message is enough:

> We've accepted the EFS terms on Claude Platform on AWS. Please send the remaining setup steps and confirm whether our organization can offer EFS to our customers.

**When to continue.** Hold the remaining setup until the account team confirms that our organization can offer EFS to customers. If the steps arrive before the confirmation does, keep waiting for the confirmation.